**`~/.claude/settings.json` and the Claude Code VS Code extension**

`~/.claude/settings.json` is a place to set permission rules, hooks, and environment variables for Claude Code. These three are Claude Code settings, and the Claude Code VS Code extension shares them with the Claude Code CLI (the command-line interface). The file is one of three routes. The same settings can also be shared with a team, or set for a whole organization with managed settings.